**Briefing: release safeguards in the Zoom plugin's macOS scenarios**

*Subject.* Among the partner-built plugins in the GitHub repository anthropics/knowledge-work-plugins is the Zoom plugin for Claude, which helps choose a Zoom surface, shape implementations and debug failures. Its Meeting SDK skill has a high-level scenarios file for macOS with three numbered example apps. Scenario 1 is an enterprise desktop collaboration app, Scenario 2 is a media-rich custom meeting app, and Scenario 3 is a training operations console. Scenarios 2 and 3 each include a safeguard tied to release or deployment.

*Scenario 2, the media-rich custom meeting app.* This app runs on a custom UI, chosen to provide a branded layout and controlled tool access. It brings in share, annotation and immersive features. Its safeguard is listed as "Keeps default UI fallback for release safety," which means the default interface remains available behind the custom one.

*Scenario 3, the training operations console.* Here the app hosts meetings with role-aware controls. Two kinds of controllers are used: breakout controllers and participant controllers. The safeguard is listed as "Adds upgrade compatibility checks before broad deployment," so the checks come ahead of a wide rollout.

*How the two differ.* The media-rich app's safeguard is a retained alternative, the default UI kept as a fallback. The training console's safeguard is a verification step, the upgrade compatibility checks, placed before broad deployment. Their feature focus differs as well: branding, tool access and media features in Scenario 2, and roles, breakouts and participants in Scenario 3.